The head of operations at a real estate company is deciding which of her teams might get use out of a new data plugin for Claude. She has research staff, a group that places capital and a group that oversees buildings the company already owns. The Yardi Matrix listing in the Claude marketplace states its intended audience directly. It says Yardi Matrix is designed for "analysts, investors and asset managers who need reliable real estate data quickly to make informed decisions." Those three roles line up with her three teams. The listing also names the shared need behind them, which is getting dependable real estate data fast enough to inform a decision. This is the listing's own description of whom the plugin serves.